**Q: Single-turn eval for a multi-turn Claude API assistant: close enough? Each turn is just a prompt and a response anyway.**

It is not close enough if you want results that apply to the real product. An eval's interaction shape, meaning whether it runs one exchange, a long conversation or an agentic loop, should match how the app is used. Some effects appear only in long multi-turn or agentic settings, and a single-turn eval won't capture them.

The mismatch also matters in reverse. A long multi-turn or agentic eval won't capture effects that show up only in single-turn use. Compare the shape of your cases with production traffic, and if it differs, say so up front so that readers can judge how far the results carry over.